# How to tune handoff concurrency and timing in cma-dispatcher

A handoff is the stage in which `cma-dispatcher` (anthropics/anthropic-cli) provisions a Kubernetes sandbox pod for a CMA session and the pod collects its work item. Two settings govern it, each available as a flag or an environment variable.

```sh
CMA_DISPATCHER_MAX_CONCURRENT_HANDOFFS=4
CMA_DISPATCHER_HANDOFF_WAIT=120s
```

**Set the concurrency cap.** `-max-concurrent-handoffs` limits how many sessions are provisioned at a time. With the value above, four handoffs in flight stop the dispatcher from polling the work queue until fewer remain. The default `0` reads the warm pool's replicas, or uses 8 when that read fails.

**Set the wait.** `-handoff-wait` is the time a session has to reach a running pod whose `fetch` container calls `GET /work-item`. If no call arrives in time, the dispatcher leaves the item for the queue to redeliver. The reclaim window of the poll is double the wait, so `120s` gives 240 seconds. When the redelivered item is still held by its pod, the ack is immediate.

**Expect the ack to trail the collection.** After a successful call the dispatcher records the pod's UID and the worker's restart count on the claim, and acks only then. An acked item is never delivered again, and a restart with no record would lead the dispatcher to treat the pod holding the token as stale and suspend it during its turn.

**Do not read a repeated id as an error.** The work id equals the session id. A message to a session whose worker has exited makes the API queue the item again, and once the pod's worker is gone that id gets a new handoff, which resumes the suspended Sandbox.